**My EFS traffic runs on Google Cloud, so which `workspace_id` goes into the user profile call?**

Your default workspace's ID. When onboarding an end customer to Enterprise Frontier Safeguards (EFS, beta) on Claude Models on Google Cloud (Google managed), this Python call creates their profile and marks it as eligible:

```python
client = anthropic.Anthropic()

profile = client.beta.user_profiles.create(
    name="Example Co",
    policy_attestations={
        "efs_edc_20261119": {
            "type": "list",
            "eligibility_list_id": "elst_011CZkZEw1jJdr7oATSiWoB2",
        },
    },
    workspace_id="wrkspc_01JwQvzr7rXLA5AGx3HKfFUJ",
    betas=["platform-efs-attestation-2026-11-05"],
)

print(profile.id)
```

The `elst_` value is the ID of Anthropic's eligibility list, which you download and match the end customer against beforehand. If the customer isn't on that list, ask your Anthropic account team. The call needs the `platform-efs-attestation-2026-11-05` beta.